PyMuPDF is a third-party Python library, imported as `fitz`, that the Claude Cookbook's Citations notebook uses to highlight cited passages in a PDF. Citations is the Claude API feature, supported on all current Claude models, that ties parts of an answer to a document you supplied. For PDFs it reports page numbers only and gives no position within the page. The notebook, which runs `claude-sonnet-5-5` through the Anthropic Python SDK, fills that gap by matching each citation's `cited_text` against the page contents with PyMuPDF and writing a new annotated PDF.

```python
import fitz  # PyMuPDF
```